Six tabs must be present before the Excel model counts as complete. They are the Revenue Model, the Income Statement, the Cash Flow Statement, the Balance Sheet, Scenarios, and DCF Inputs, the last holding inputs for a discounted cash flow valuation. The cash flow statement and balance sheet must be full, with every line item, and the Bull (optimistic but achievable), Base (most likely) and Bear (downside) cases must all be finished. This is the Completeness standard of Task 2 in the initiating-coverage skill of Anthropic's anthropics/financial-services repository.